**Letting search results, but not fetched pages, supply URLs**

A developer may want a Claude Managed Agents agent to fetch URLs that turn up in web_search results while ignoring those that appear in earlier web_fetch results. By default both tools' results count. To narrow that, give the web_fetch config an `only` list naming "web_search" under `url_sources.server_tool_results`. That field also takes an `except` list, "none" or "all", and "web_search" and "web_fetch" are the sole names its lists permit. Send the config with `POST /v1/agents` and the beta header `managed-agents-2026-04-01`.

```json
"url_sources": {
  "server_tool_results": {
    "type": "only",
    "tools": [{"type": "tool_reference", "name": "web_search"}]
  }
}
```